**412 and 422 in a FHIR API**

When the ETag sent in an If-Match header does not match, a FHIR server should answer `412 Precondition Failed`. An invalid enum value, such as an unrecognized `Observation.status`, calls for `422 Unprocessable Entity`, and so does a missing required field. Answering the ETag mismatch or the bad enum value with a 400 is listed among the common mistakes in the fhir-developer skill, the FHIR API development guide within Anthropic's Claude for Healthcare plugin.